# Welcome note for a developer joining our Claude integration

You'll be working on a Java service that calls the Claude API through the Anthropic Java SDK. These are the things to know before your first run.

Your JDK version is unlikely to be a problem. The SDK needs Java 8 or anything newer, and the API calls read identically on every JDK that it supports.

Our service builds its client with `fromEnv()`, which picks up settings from outside the code:

```java
AnthropicClient client = AnthropicOkHttpClient.fromEnv();
```

It recognizes three environment variables. `ANTHROPIC_API_KEY` holds an API key, `ANTHROPIC_AUTH_TOKEN` holds an auth token, and `ANTHROPIC_BASE_URL` holds the base URL, which defaults to `https://api.anthropic.com`.

You will see two other styles in Java SDK code. One is fully manual:

```java
AnthropicClient client = AnthropicOkHttpClient.builder()
    .apiKey("my-anthropic-api-key")
    .build();
```

The other loads external settings and also supplies the key in code:

```java
AnthropicClient client = AnthropicOkHttpClient.builder()
    .fromEnv()
    .apiKey("my-anthropic-api-key")
    .build();
```

Whichever style you use, create only one client per application. Each client owns a connection pool and thread pools, and sharing them between requests is more efficient.

Find out what kind of key you were given. A personal or service account key that is scoped to the organization needs a workspace ID as well, and that ID travels in the `anthropic-workspace-id` request header. The Java SDK has an option for selecting the workspace on each request.